`!restart`, used at a Slack channel's top level, replaces the channel's own Claude Tag session. That session is the one that reads top-level messages and handles top-level @-mentions of Claude, carrying context across separate top-level asks. It is separate from the sessions bound to individual threads in the channel.

```
!restart
```